A warm cache is required to validate a Claude API prompt caching change. The procedure is to send the sample requests sequentially and to start measuring at the second request. Cache writes are billed at 1.25x, so a measurement taken against a cold cache is dominated by those writes. In that case prompt caching, which lowers spend without lowering output quality, appears in the results as a cost regression even though it is a real saving.